**Honestly, my worry is that Claude Cowork will wander through my drive and delete something without telling me. Can it?**

The concern is reasonable, since Claude Cowork takes real actions on your files and in connected tools, but Anthropic describes several controls. You choose the folders and tools, and Claude is designed to work only within what you choose. Deleting anything needs your approval. If you enable permissions settings, Claude also shows its plan and waits for your approval before doing anything significant; that check depends on turning those settings on. You can redirect Claude or stop it at any time during a task.